For coding work where the cost per attempt matters more than the last several points of accuracy, Anthropic's internal agentic-coding benchmark offers one reference. A model priced at $0.33 USD per attempt scored 77.8%, about 9 points under Claude Opus 5.5 at its default effort, for roughly two fifths of that model's cost. The measurement dates from September 24, 2026, and used one attempt per task with no advisor model. The cheaper model was Claude Sonnet 5.5 at its default `high` effort.